**Is there such a thing as a temporary instruction in the Claude API? My coding agent forgets to lint before declaring victory.**

There is, in beta: a turn-scoped system message. Give a `role: "system"` message the field `clear_at: "next_user_message"` and send the beta header `mid-conversation-system-clear-at-2026-08-21` with the request:

```json
{
  "role": "system",
  "clear_at": "next_user_message",
  "content": "Run the linter before you report that a task is done."
}
```

In a tool loop, its position is after the user message that carries the `tool_result` blocks. Claude reads it until the next user message arrives, when the API clears it. If you run Claude Sonnet 5.5, don't send one after every tool result, because that model can ignore operator reminders sent that way as a prompt injection.